`--scope-id` is the `ant` CLI flag that limits a Files API listing to one Claude Managed Agents (beta) session. It is passed to `ant beta:files list` together with `--beta`, which sends the beta header that the filter requires:

```
ant beta:files list --scope-id <session_id> --beta managed-agents-2026-04-01
```

The raw HTTP equivalent is the query parameter `?scope_id=<session_id>` on the list request, accompanied by the header `anthropic-beta: managed-agents-2026-04-01`.